# "Require this organization in Claude Desktop"

"Require this organization in Claude Desktop" is the setting to turn on when the Enterprise Admin Console manages Claude Desktop on 3P (the desktop app on a third-party provider). People who belong to both the Claude Enterprise organization and the console organization must then switch. The setting doesn't enforce sign-in. For enforcement, admins remove the Claude Enterprise organization's ID from `forceLoginOrgUUID`, the key that limits which organizations users can sign in to in Claude Desktop. They do this after the last wave of users has moved, except for users who keep Claude Enterprise.